A data analyst on Windows keeps monthly exports on the department file server and asks Claude Code to search `\\server\share\file` for a customer code. Searches in his local project run silently, so he is surprised when this one stops for approval.

Claude Code gives reads from a network path their own permission check when they come from Claude's file-reading tools, such as Read, Grep, and Glob. A network path is one that can reach another computer. On Windows that means a UNC path like the one he typed; on macOS and Linux it means a `/net` automount path such as `/net/fileserver/notes.txt`.

The check exists because merely looking up such a path can contact the host it names. On Windows, that contact can send the host your credentials, so the analyst should look at which host the path names before approving.